**Healthy output from a newly started tunnel**

Route names such as `docs` and `search` showing up in the client's log, with no `at capacity` entry, are what a healthy Docker Compose start of a Claude Enterprise MCP tunnel looks like. That output confirms Anthropic's acceptance of the connect token, while proof of a correct domain and certificate still has to come from a tool call made through the tunnel. The route names appear on lines marked `relay authenticated`, which this command finds along with any capacity message:

```bash
docker compose logs tunnel-client | grep -E "relay authenticated|at capacity"
```